An `AnthropicWebhookException` in a Java webhook handler for Claude Managed Agents (beta) is the failure outcome of webhook verification. The successful outcome is a parsed event, returned after the signature and timestamp have been checked. Both outcomes come from one Anthropic Java SDK method, `client.beta().webhooks().unwrap(...)`. In the example, `rawBody` is the request body as received and `requestHeaders` holds the request's headers.

```java
// Returns the parsed event, or throws AnthropicWebhookException
var webhookEvent = client.beta().webhooks().unwrap(UnwrapWebhookParams.builder()
    .body(rawBody)
    .headers(Headers.builder().putAll(requestHeaders).build())
    .build());
```